The material-contract-schedule skill in the corporate-legal plugin of Anthropic's claude-for-legal repository tells Claude where to get the data for a material contracts disclosure schedule and what to do about gaps. Fields such as counterparty name, date and contract value are pulled from existing diligence extractions. For anything absent, the instruction reads: "If a field is missing, flag it — don't guess."